For a weekend coding class, an instructor plans to sell USB drives holding the unchanged source code of FFmpeg 7.0.2, with paid help afterward. Is charging allowed, and what must be on each drive?

FFmpeg 7.0.2 is listed under GPLv3 in the anthropics/skills repository's `THIRD_PARTY_NOTICES.md`. Section 4 of GPLv3 permits conveying verbatim copies of the Program's source code, as received, in any medium. The instructor must conspicuously and appropriately publish an appropriate copyright notice on each copy. Notices stating that the license and any non-permissive terms added under section 7 apply to the code must stay intact, as must all notices of the absence of warranty. Every recipient must get a copy of the license along with the Program.

Charging is permitted: the distributor may set any price or no price for each copy, and may offer support or warranty protection for a fee.